When Anthropic has verified the identity of a developer, that developer's plugins count as verified plugins in the Claude marketplace. One listing with this status is the plugin for checking balances, viewing orders, analyzing markets and backtesting strategies through Claude. That plugin is Revolut X, from Revolut LTD., and its developer tier reads "Verified".